Whether a Zoom request involves REST calls, webhooks or both is detected by keyword matching in the partner-built Zoom plugin's chaining guide. Five phrases signal webhooks: `webhook`, `event`, `meeting.started`, `participant` and `real-time update`. Five others signal REST: `create meeting`, `update meeting`, `list users`, `rest api` and `/v2/`. Because the query is converted to lowercase first, "Create Meeting" matches as well. The results are stored as `needsWebhook` and `needsRest` inside the function `chooseRestWebhookChain`.

```ts
const q = query.toLowerCase();
const needsWebhook = /webhook|event|meeting\.started|participant|real-time update/.test(q);
```